Renée is connecting her team's project tracker so that Claude can use it from Slack. She's logged in as herself on the token page, about to generate a key, when she wonders whose name will appear beside Claude's actions.

For Claude Tag, which is Claude working in Slack channels on Team and Enterprise plans, the credential should come from Claude's own account in the tool. Renée signs in to the tracker as Claude instead. She creates the credential named in that tool's Claude Tag connection guide, which is usually an API key or personal access token from the tool's settings, and copies it.

Since Claude's account owns the credential, the tracker's audit log records Claude's actions under Claude's name. The copied key is then added as a connector on the Claude Tag admin page.